The SpotDraft plugin for Claude, which connects Claude to a SpotDraft contract workspace, provides two tools for counterparties: `get_counter_parties` and `get_counter_party_details`. For templates it provides three: `get_templates`, `get_template_details` and `get_template_metadata`. Its tool list in the Claude marketplace also includes `get_key_pointers` and `get_analytics_catalog`.